A beekeeping-supply shop wants an AI agent that answers questions about hive equipment. Its Java developer began by writing a constant to hold the API key, then stopped, since that string would land in the repository along with everything else.

The Anthropic Java SDK has a default way to build a client that needs no key in the code. It takes one import and one statement:

```java
import com.anthropic.client.okhttp.AnthropicOkHttpClient;

var client = AnthropicOkHttpClient.fromEnv();
```

`fromEnv()` resolves credentials from the environment: the `ANTHROPIC_API_KEY` variable, the `ANTHROPIC_AUTH_TOKEN` variable, or a profile created by `ant auth login` in the Anthropic CLI. The developer deletes the constant and supplies one of those three. The resulting `client` is the object on which the Claude Managed Agents beta calls, such as `client.beta().agents().create`, are made.